**Which admin to contact when Claude doesn't answer in Slack**

Watch the suggestion list as you type `@Claude`. If no **Claude** entry with an **APP** badge appears, the workspace lacks the Claude app, and installing it is a job for the Slack admin. If the mention goes through and no answer comes back, the channel's setup is incomplete. That fix belongs to the Claude organization admin, who has to enable Claude Tag for the channel in question.